**Taking a Go, PHP or Ruby memory example to production**

Two changes separate Anthropic's Go, PHP and Ruby memory examples from production code. Their in-memory stores exist to keep the samples self-contained, so real storage has to be swapped in, and they omit path validation, so a check confining requests to `/memories` has to be added. Go and Ruby code also drives the loop of tool requests and results directly, because those SDKs ship no helper for the Claude API memory tool. In PHP, the handler closure goes inside a general-purpose wrapper named `BetaRunnableTool`.